Ten squads share the monorepo that Kwame administers, and each one handed him a file of rules for automated pull request reviews. He wired in all ten, and some squads say that their rules are missing.

Claude Code's Code Review limits what the root `REVIEW.md`, its review instructions file, can include through lines such as `@review-api.md`. At most eight different files can be included, and `REVIEW.md` together with its included files must stay under 150,000 bytes. A file that would reach the byte limit is skipped whole, not cut short. The check run on the pull request reports how many include lines were skipped for either limit.

Kwame reads that count, merges related squads' rules until eight files or fewer remain, and trims text to stay under 150,000 bytes combined. Includes apply only when `REVIEW.md` is read from a protected branch.